**Self-hosted sandboxes and MCP tunnels: two independent features**

Self-hosted sandboxes determine where the agent's code runs in Claude Managed Agents (beta), moving tool execution onto infrastructure you control. MCP tunnels determine something else: how Anthropic reaches MCP servers inside your network. Neither feature depends on the other. Combine them when you want execution and tool access alike to remain within your boundary.